Creating a brand-new workspace with Enterprise Frontier Safeguards (EFS) enabled doesn't guarantee that access by Anthropic personnel is recorded from the first request. Recording may begin as much as 2 hours after activation, in new workspaces as well as existing ones, and access during those hours might go unrecorded. This is the startup delay of Access Transparency, a Compliance API record, in the organization carrying EFS customers' traffic on Claude Platform, Claude Platform on AWS, or Claude Models on Google Cloud (Anthropic managed).